Fallback credit redemption, which some Messages API requests perform, fails from a `limited` cloud sandbox in Claude Managed Agents (beta) with any organization's key. The session's organization sees 400, and another organization sees 400 or 403. A broader rule covers keys from another organization: Messages API, Message Batches API, Models API and similar requests return 403 in general. Both errors reach sandboxes in stages from December 14, 2026.